A freelance developer belongs to two organizations in Claude Console: his own studio's and that of a client who sells furniture online. He is about to build the client's product-description tool on the Claude API and wants to know where he chooses between them.

He makes the choice while signing in to `ant`, the command-line tool for the Claude API:

```bash
ant auth login
```

The command opens his browser. On the first sign-in, a person who belongs to more than one organization selects one, so he picks the furniture client's. After the organization, he selects a workspace. A developer with a single organization has no organization to select and picks just the workspace.

Once he has finished, the Anthropic SDK and the CLI use these credentials automatically, unless the `ANTHROPIC_API_KEY` environment variable is set.